Enterprise Frontier Safeguards (EFS) comes with two separate approvals from Anthropic. The first decides whether a company can turn EFS on at all, since only approved companies can. The second decides who may use it: by default EFS is for the organization's internal use only, and that changes only if Anthropic approves the company to offer EFS to its customers. EFS is in beta.